Priya has cloned the Agent SDK workshop repository (anthropics/agent-sdk-workshop) for a team hack day, and by lunchtime she still has no idea what to build. She does not want to spend the afternoon writing integrations either.

The workshop offers ten one-line agent ideas that run on its existing tool library, so none of them needs a new tool. Each idea is mapped to tool categories drawn from `knowledge`, `schedule`, `memory`, `support`, `code` and `ops`, and to sub-agents drawn from `researcher`, `verifier`, `classifier`, `writer` and `summarizer`.

The ten are Onboarding buddy, Deal desk, QBR prep, Internal help desk, Release notes writer, Runbook auditor, Meeting debrief, Escalation router, Postmortem assistant and Vendor review. Priya can pick the job closest to her team's daily work and take its categories and sub-agents from the mapping.